**The orchestrator-subagent pattern and Claude Code**

Orchestrator-subagent is a hierarchical way to coordinate agents. One agent, the orchestrator, acts as a team lead: it decides how to approach a task, does some subtasks directly if it chooses, sends others to subagents, and combines what they report into a final output. Anthropic advises using it when a task decomposes clearly and the pieces depend little on one another, as when an automated code review hands security, test coverage, code style and architectural consistency checks to separate specialists.

Claude Code uses this pattern, according to Anthropic's April 2026 article on coordination patterns. Its main agent writes code, edits files and runs commands itself. When it needs to search a large codebase or investigate independent questions, it dispatches subagents in the background so that work continues while results stream back. Each subagent has its own context window and returns distilled findings, which keeps the orchestrator's context on the primary task while exploration happens in parallel.

The pattern has two stated weaknesses. The first is that the orchestrator becomes an information bottleneck. In the code review system, a security subagent might find an authentication flaw that affects the architecture subagent's analysis. That finding has to travel back through the orchestrator, which must recognize the dependency and route it appropriately. After several such handoffs, critical details are often lost or summarized away.

Throughput is the second. Subagents run one after another unless they are explicitly parallelized, and a system run that way incurs multi-agent token costs without the speed benefit.